**Q: I've run agent-written code before and isolation plus timeouts are always the pain points. How does CodeRabbit handle those on Vercel?**

Two Vercel products split the job, according to Anthropic's September 23, 2026 article on Claude Marketplace. Vercel Sandbox handles isolation: it runs each CodeRabbit agent's code in an isolated Linux microVM with its own filesystem and network, away from other jobs and from CodeRabbit's own systems. Vercel Workflows coordinates the work, so long-running jobs can pause, resume and finish without hitting a time limit. CodeRabbit needs this because it builds on Claude to validate AI-generated code, and its agents both write and test code.